Enabling outbound web identity federation for Claude Platform on AWS can produce messages that sound worse than they are. A short delay in the IAM change may surface on the first sign-up submit as the banner "Sign-up failed: Failed to enable OutboundWebIdentityFederation"; pressing **Continue** a second time is the response. An account where the feature was switched on earlier replies to `aws iam enable-outbound-web-identity-federation` with `[ERROR] (FeatureEnabled) ... already enabled`, which means you can move on.